One annotated Go struct can serve both as a tool handler's input type and as the origin of the schema that Claude sees. With the beta tool runner in Anthropic's Go SDK for the Claude API, the schema is generated for the developer, unlike in a manual loop, where `ToolParam.InputSchema` is filled from a map. The generation reads the struct's `jsonschema` tags:

```go
City string `json:"city" jsonschema:"required,description=The city name"`
```